# Postmortem: a Claude API workspace key was deleted too early

**Summary.** A reporting service that calls the Claude API through the Python SDK lost access during a planned move from a legacy workspace key (a key that acts as no one and works in the workspace it was created in) to a service account key.

**What happened.** The service had two components. The web process read its key from the environment:

```python
client = Anthropic()  # reads ANTHROPIC_API_KEY
```

The background worker loaded its key from a secrets manager:

```python
client = Anthropic(api_key=key_from_your_secrets_manager)
```

The engineer updated `ANTHROPIC_API_KEY`, overlooked the secrets manager entry, and clicked **Delete** on the workspace key. Deletion is permanent, so the worker could not be restored by turning the old key back on.

**Recovery.** The new secret had not been saved anywhere else. The Admin API's key endpoints never return a secret, so they could not supply one. An organization admin created another service account key on the API keys page of the Claude Console (`platform.claude.com/keys/api-keys`), which is where Developer API keys come from.

**Corrections.**

1. Follow the full sequence: choose the key type, create the key, deploy it, and only then retire the workspace key.
2. Count deployment as finished when every place that reads the old key holds the new one. The usual places are the `ANTHROPIC_API_KEY` environment variable and a secrets manager entry, and this service used both.
3. Retire in stages. Disable the workspace key on the API keys page, check that requests still succeed, and delete it afterward. A disabled key can be turned back on with **Re-enable**, except while **Allow creating new API keys** is turned off.